# Worked example: subscribing to new email with an MCP Events client

An agent should react whenever an email from an `anthropic.com` address arrives. This example uses the Python client SDK sketched in the non-normative appendix of SEP-3415, the Events extension for the Model Context Protocol (created 2026-10-05).

The subscription API is dynamic because event names and arguments are unknown when the code is written. A client finds them at runtime by calling `events/list`, and the LLM typically drives the decision. Suppose the list includes `email.received`.

```python
client = MCPClient(
    server_url="...",
    webhook=WebhookConfig(
        url="https://proxy.example.com/hooks/client123",
    ),
)

sub = await client.subscribe(
    name="email.received",
    arguments={"from": "*@anthropic.com", "redact_pii": True},
)

async for event in sub:
    details = await client.call_tool("get_email", {"id": event.data["messageId"]})

await sub.cancel()
```

`WebhookConfig` is optional and global to the client. It names the callback URL for webhook delivery, in which the server POSTs signed events. For each subscription the SDK generates a `whsec_` secret, and passing `secret_provider=...` supplies your own instead.

`client.subscribe` takes the event name and its arguments and returns a subscription object. The `async for` loop receives events the same way whether they came by poll, push or webhook. Here each event's `messageId` is handed to the `get_email` tool. Calling `sub.cancel()` unsubscribes.

Nothing in the code touches delivery mechanics. The SDK transparently selects the delivery mode, runs poll loops, manages the push stream lifecycle and refreshes webhooks. It also tracks cursors (resume positions), deduplicates by `eventId`, handles gaps and the `truncated` flag, and reconnects.